**When Claude Code's first answer misses on one point**

Imagine that Claude Code delivers a change that is mostly right but alters a public API. Rewriting the original prompt from scratch is unnecessary. A short reply that names the problem and asks for the signature to stay the same is enough, and Claude will fix that one issue while leaving the rest of its work intact. The habit has a memorable label: correct it like a colleague, not a search engine.